Six routes on `api.anthropic.com` make up the single network rule, and an allowlist limits filesystem access, in a `policy.yaml` that governs one NVIDIA OpenShell sandbox per Claude Managed Agents session. The host's environment key stays outside these sandboxes because `ant beta:worker run` takes a per-session token from stdin by way of `--work-secret-file`. No SDK worker is involved, since host and sandbox both use the `ant` CLI. The demo built this way is `openshell/`, among the self-hosted sandboxes in Anthropic's claude-quickstarts repository.